**Appeal rights in the Decision & Notification subskill**

The Decision & Notification subskill of the Prior Authorization Review skill, a Claude Code skill for health insurance payers in Anthropic's anthropics/healthcare GitHub repository, describes appeal rights as legally required. Its implementation hint for Claude reads "Legally required appeal rights: Always include in denials". The same point returns in its list of common mistakes to avoid: "Don't forget appeal rights in denials". In default mode the skill's AI recommends only APPROVE or PEND and never DENY, but a user can override a recommendation and choose DENY with a stated reason.